**Purview sensitivity labels in the Compliance API (beta)**

The Claude changelog entry "Compliance API now shows Microsoft Purview sensitivity labels in beta", dated Dec 9, 2026, is Anthropic's announcement that eligible Claude Enterprise organizations can get the Microsoft Purview sensitivity labels of uploaded files through the Compliance API. A sensitivity label is a marking such as Confidential that comes from the file itself. The entry marks the feature as Beta, lists the product as Claude and gives the account type as Enterprise.